**Q: I mostly write Python, with a bit of Go on the side. What does the style guide in the plugin-dev sample plugin's code-standards skill have for me?**

For Python, `references/style-guide.md` in the `code-standards` skill of the sample `code-quality` plugin (plugin-dev, anthropics/claude-plugins-official) sets two rules. Imports go in the order standard library, then third-party, then local. All function signatures use type hints.

```python
import os
import sys

import numpy as np
import pandas as pd

from app.models import User
from app.utils import helper
```

```python
def calculate_average(numbers: list[float]) -> float:
    return sum(numbers) / len(numbers)
```

Go is handled by a pointer to another file. The guide refers readers to `references/go-style.md` for Go, `references/rust-style.md` for Rust and `references/ruby-style.md` for Ruby.